Each compiled-in `ClaudeModel` constant does two things in Claude for Foundation Models, the beta Swift package for Apple's Foundation Models framework. Its name mirrors an API model ID, so `.opus5` means `claude-opus-5`. It also carries that model's capabilities, the declaration of what the model accepts, which the package uses to determine which request fields to send.

```swift
ClaudeLanguageModel(name: .opus5, auth: auth)
```